**Q: I've built several MCP servers and have opinions on how tool results should be structured. Which group owns that topic?**

Take it to the Core Primitives working group of the Model Context Protocol (MCP). The group concentrates on three aspects of tool results: their shape, their stability, and their audience. This work falls under the Improved Primitives area of the MCP roadmap. Kurtis Van Gent and David Soria Parra are the two leads, and the Discord channel is `#core-primitives-wg`. A neighboring group, Progressive Disclosure, handles a different question, which is how MCP primitives might be organized beyond flat lists, so feedback on the form of a tool result fits Core Primitives better.